**Claude in Chrome in auto mode: per-site check**

Claude in Chrome, when used in auto mode, changed its permission handling in Claude Code 2.1.275 (September 17, 2026). Calls that auto mode's classifier had approved skipped the extension's per-site check, matching what bypass mode does. The skip was limited to classifier-approved calls. This fixed a failure in which `browser_batch` returned "Permission denied" after a redirect.